An independent contractor named Kofi sent a renovation agreement to a homeowner last week. Now he wants to know whether it has been signed, and if so he wants the finished copy; if not, he wants a link the homeowner can use to sign.

The SignNow MCP server, which connects Claude to his SignNow account, includes retrieval tools for each of these questions. `get_invite_status` covers tracking the invite, the signature request he sent. `get_signing_link` gets a signing link, and `get_document_download_link` gets a link for downloading the document. `get_document` fetches the document itself. Kofi describes what he wants in plain language, such as asking whether the renovation agreement is signed yet, and Claude handles the SignNow action through the matching tool.